Create the working directory first, then start the worker: the `ant` CLI worker for self-hosted Claude Managed Agents (beta) requires that the directory already exist. It receives the downloaded skills and is where tools read and write files. Mac hosts can't get `/workspace` from `mkdir`, since the root volume is read-only, but a `workspace` directory under your home directory is a valid choice. The default is the current directory (`.`), and the flag that changes it is `--workdir`.